**Q: A colleague told me that since January 2026 Claude.ai has no OAuth fallbacks left at all for MCP servers without PRM. Is that right?**

A: No. The draft announcement in Anthropic's anthropics/claude-ai-mcp repository removes one mechanism, effective January 8, 2026: the path-aware fallback, which appended a Model Context Protocol (MCP) server's path to the metadata URL when Protected Resource Metadata (PRM) discovery failed.

Two other mechanisms remain unchanged. One is root-based discovery at `/.well-known/oauth-authorization-server`, with no server path added. The other is the set of default endpoint conventions, `/authorize`, `/token` and `/register`. A server without PRM is still tried through root-based discovery, and the default endpoints serve as the fallback if that also fails.